**`\InvalidArgumentException` from the PHP client constructor**

`\InvalidArgumentException` is what `Anthropic\Client` throws in v1 of the Anthropic PHP SDK (Claude API version `2026-10-21`) when it receives more than one of its three credential arguments: `apiKey`, `authToken`, and `credentials`. The message lists the arguments it received. Only `null` counts as not passed. An empty string is a passed value, so `new Client(apiKey: '')` sends no credential.

```php
// "Pass at most one of `apiKey`, `authToken`, or `credentials`. Received `apiKey`, `authToken`."
$client = new Client(apiKey: $key, authToken: $token);
```

Before v1, that line sent the key as `X-Api-Key` and the token as `Authorization`.